**Q: We have a huge number of repos on GitHub. Is there a cap on how many I can put in a Claude Tag Bundle through the API?**

Yes. With the Claude API's beta Update Bundle Repositories endpoint, `repositories` (write access) and `read_only_repositories` (read-only access) can each contain up to 1,000 distinct entries whenever the update adds an entry. If your update adds something and either the request or the Bundle would end up holding more than the limit, the call fails with HTTP 400 and `repository_limit_exceeded` in `error.details.error_code`.

The limit is tied to additions: that error is defined only for updates that add an entry.